# Field Glossary: What Each Context Editing Number Counts

Context editing on the Claude API (beta, header `context-management-2025-06-27`) uses three units: thinking turns, tool uses and input tokens. This glossary sorts the fields by where they appear.

## In the request

Thinking block clearing and tool result clearing can run together. In the Python SDK, pass one object per strategy in `context_management["edits"]` on `client.beta.messages.create` with `betas=["context-management-2025-06-27"]`, placing the thinking strategy first.

**`keep` on `clear_thinking_20251015`** counts assistant turns. `{"type": "thinking_turns", "value": 2}` retains thinking blocks from the last two, including the turn in progress.

**`keep` on `clear_tool_uses_20250919`** counts tool use/result pairs. `{"type": "tool_uses", "value": 5}` retains the five newest, since the API removes the oldest interactions first. Without it, three are kept.

## In the message response

The `context_management.applied_edits` list describes what was removed:

```json
[
  {"type": "clear_thinking_20251015", "cleared_thinking_turns": 3, "cleared_input_tokens": 15000},
  {"type": "clear_tool_uses_20250919", "cleared_tool_uses": 8, "cleared_input_tokens": 50000}
]
```

**`cleared_thinking_turns`** is the number of thinking turns cleared, and it belongs to the thinking entry.

**`cleared_tool_uses`** is the number of tool uses cleared, and it belongs to the tool entry.

**`cleared_input_tokens`** appears in both entry types and gives the input tokens that strategy removed.

## In the token counting response

Sending the same edits to the token counting endpoint previews the prompt size:

```json
{"input_tokens": 25000, "context_management": {"original_input_tokens": 70000}}
```

**`input_tokens`** is the final count after context management has been applied.

**`original_input_tokens`**, nested under `context_management`, is the count before any clearing took place.